# How to run an IP clause review with the ip-legal plugin

The `ip-clause-review` skill belongs to the ip-legal plugin, also called IP Counsel, in Anthropic's GitHub repository anthropics/claude-for-legal. It reviews an agreement's intellectual property clauses: assignment, ownership, license grants, warranties and indemnities. Use it for IP terms in employment, consulting, SOW (statement of work), vendor or licensing agreements, or to check assignment language or license scope.

**1. Complete the practice profile.** The skill tells Claude to load the plugin's practice profile, a file named CLAUDE.md that describes your team's practice, before reading any agreement. If the file is missing or still contains placeholders, Claude is to stop and send you to `/ip-legal:cold-start-interview`.

**2. Supply the agreement.** The argument can be a file path, a Google Drive link or pasted text. With no agreement supplied, Claude is told to ask for one.

```
/ip-legal:ip-clause-review ~/Documents/vendor-sow.pdf
/ip-legal:ip-clause-review https://docs.google.com/document/d/...
/ip-legal:ip-clause-review
```

**3. Name the matter, if asked.** The skill checks `## Matter workspaces` in the practice-level CLAUDE.md. Workspaces are disabled by default for in-house users, and the review then uses practice-level context without mentioning matters. If they are enabled and no matter is active, Claude asks you to run `/ip-legal:matter-workspace switch <slug>` or to say `practice-level`.

**4. Collect the output.** With an active matter, the skill loads that matter's `matter.md` and writes to `~/.claude/plugins/config/claude-for-legal/ip-legal/matters/<matter-slug>/`. It is instructed never to read another matter's files unless `Cross-matter context` is `on`.

The plugin describes every output as a draft for attorney review, not a legal conclusion.